# Choosing evidence sources for a grounded answer on the Claude Messages API

An application that answers questions with references can bring its evidence to Claude in several ways. Each route has its own rating for zero data retention (ZDR, Legacy and the beta Enterprise Frontier Safeguards version) and for HIPAA readiness.

| Route | ZDR | HIPAA |
| :-- | :-- | :-- |
| Search results (`search_results` source) | Yes | Yes |
| PDF sent inline in `/v1/messages` | Yes | Yes |
| Upload to `/v1/files` | No | No |
| `web_search`, dynamic filtering off | Yes | Yes |
| `web_fetch`, dynamic filtering off | Yes | No |
| Either web tool, dynamic filtering on | No | No |

**If the evidence is a PDF,** inline delivery is the form that HIPAA eligibility covers. A Files API upload remains until it is explicitly deleted or reaches its configured expiration.

**If the evidence is on the web,** check the tool version. `web_search_20260209`, `web_fetch_20260209` and later versions use dynamic filtering by default, and that mechanism relies on code execution. Setting this field on the tool disables it:

```json
"allowed_callers": ["direct"]
```

**If a specific page must be fetched,** account for the publisher. The site might retain request data, such as the fetched URL and request metadata, according to its own policies. No version of web fetch is HIPAA eligible.

Two supporting features add no restriction. Citations are fully eligible for both arrangements, and so is token counting at `/v1/messages/count_tokens`, which sizes a request before it is sent. These ratings hold for the Messages API. In Claude Managed Agents, no feature is eligible for Legacy ZDR or HIPAA readiness, apart from self-hosted Managed Agents under Legacy ZDR.